**Question:** How can Anthropic verify a token that my SPIRE trust domain signed? Where would it find the keys?

**Answer:** In `discovery` mode, it finds them through the SPIRE OIDC Discovery Provider, a standalone helper that connects a SPIRE trust domain to standard OIDC. The provider publishes two things:

- the discovery document at `/.well-known/openid-configuration`
- a JSON Web Key Set (JWKS) endpoint for the trust domain's JWT signing keys

Once the provider is running, a JWT-SVID (SPIRE's signed JWT for a workload identity) validates like any other OIDC token. For Workload Identity Federation to the Claude API, you register the provider's discovery URL as a federation issuer, and it must be publicly reachable over HTTPS. The alternative is `inline` mode, where you register the JWKS with Anthropic directly.